Deal-tracker, a skill in the investment-banking plugin of Anthropic's anthropics/financial-services repository, names three situations for its use: managing a book of business, tracking process milestones, and preparing for weekly deal reviews. Its description lists six trigger phrases: "deal tracker", "deal status", "where are we on", "process update", "deal pipeline" and "weekly deal review". The plugin's README also lists a command for tracking live deals, milestones and action items:

```
/deal-tracker
```